**Comparison: four areas where Anthropic places Claude Code in government engineering**

Anthropic's webinar "Claude Code for State and Local Governments" says that Claude Code, the company's agentic coding tool, fits state and local engineering in four areas. Anthropic separately lists four multi-step jobs that it says the tool handles and that normally take a sprint. The two lists line up one to one.

| Area named in the webinar | Job Anthropic says Claude Code handles |
|---|---|
| Legacy comprehension and documentation | Read and explain an undocumented system |
| Test generation | Generate the missing tests |
| Safe targeted changes | Make a targeted change with confidence |
| New-service delivery | Scaffold a new service end-to-end |

The rows can be read against the two pressures that Anthropic's webinar page describes.

**Existing systems.** The page says that every mandated rule change is a risk, since no one is certain what else it affects. The first three rows deal with code that an agency already runs: explaining it, testing it and changing a specific part of it.

**New services.** The page also says that the same teams are on the hook for online applications, status portals and public dashboards, and that this work stays in the backlog because legacy systems absorb all the available hours. The last row deals with that work.

Beyond the four areas, the webinar takes up two further topics. One is how deployment that is terminal-based and repo-local can help an agency scale beyond pilots. The other is how to get started.